**Deleting a Cowork task or Dispatch chat**

Deletion of a Cowork task or a Dispatch chat was changed in Claude Desktop v4.29.0 (2026-10-27). When the deletion can't be completed, the task or chat is kept with an error, and the user can try again. The same release made deleting a Dispatch chat also remove earlier copies of that chat on the computer.